Telling an agent to push through problems raises a question: what should it do on finding that someone intentionally denied it access? For Claude Fable 5.2, the suggested answer is to leave that restriction alone, state clearly what it found, and look for a different safe way to finish. Protected files and safety guardrails are handled likewise, while a timeout or a broken tool is something to diagnose and work through. This split between deliberate blockers and ordinary obstacles comes from Anthropic's "Finishing work" system prompt text, which is meant to be adapted to the application at hand.